While Claude is rewriting a long Google Doc, you are free to move to another browser tab and do something else. Closing is different from switching: shut the file's tab or the side panel, and Claude stops. For a task to run to completion in the beta Claude for Google Workspace extension, in Docs, Sheets, or Slides, leave its sidebar open until the work is done.